One shared set of instructions drives both coding agents at a marina berth-booking company, telling each when to seek help from a stronger model. One agent runs on Claude Haiku 4.5, the other on Claude Opus 4.8, and the same wording suits neither.

Both use the advisor tool, a beta Messages API feature (tool type `advisor_20260301`, header `advisor-tool-2026-03-01`) in which the executor, the model doing the work, consults a higher-intelligence advisor model mid-generation. The prompt should follow the executor and its workload.

The Claude Haiku 4.5 agent mostly writes code, so it takes Anthropic's alternative Haiku block, a system prompt that pushes for earlier consults. It would keep the standard suggested blocks if much of its work were lookup or retrieval. Opus executors typically consult at an appropriate rate unprompted, so the Claude Opus 4.8 agent starts with nothing extra. Anthropic's Opus checkpoint block goes in only after transcripts show skipped consults that would have helped.